**How is Claude supposed to word it when I dispute a clock mismatch during Claude for Manufacturing setup? Will it argue with me?**

The plugin's `onboarding` skill tells Claude to state a disputed clock skew plainly and without argument. Its example wording reads:

> *"Your MES export reads one hour ahead of NetSuite on the same work order completion. I've recorded both declarations as you gave them and flagged the skew, so anything that correlates these two sources will say the alignment is unverified. Worth having IT check the MES server clock."*

The declarations are the timezones you gave for each system. They are recorded as you stated them, the mismatch is flagged so later correlations carry the "unverified" caveat, and the server clock is referred to IT.